The openshell-policy design in anthropics/claude-quickstarts limits a Claude Managed Agents agent that floods the reviewer, the service that decides agents' proposals for network rules. Each sandbox gets five proposals per pass with one proof each, and a component called the breaker covers what is rejected. One cost remains: in `claude` mode, each proposal that lies inside the ceiling (the signed maximum access) still costs a reviewer session.